**`axt-verify` exit status `1`: changed, stuck or duplicated events**

Exit status `1` from `axt-verify`, Anthropic's verifier for the Access Transparency transparency log (beta), is a verification failure. It covers an event inside the run's window that differs from an earlier run's record: different leaf (log entry) bytes, a different index, or no index where it had one. It also covers an event still pending, meaning beyond the latest published checkpoint, 24 hours after the run first saw it. Finally, it covers one activity `id` at two indices, or twice at one index with different content, within one run or one `events FILE` input.